**Designing failover for long generations. Can I stack the SDK's fallback middleware on top of auto-resume so each resumed request has a backup model?**

That design won't work. The Claude SDK's fallback middleware returns an error for any request that enables Resumable Messages, the beta feature (header `resumption-2026-10-08`) for continuing paused turns with a token. The middleware doesn't work with automatic resuming either.

The alternative is server-side fallback, where it is available. It has a limit that affects your plan: when the SDK resumes automatically, a turn may span several requests, and only the first of them can fall back on the server. The resuming requests that follow can't, so don't count on a backup for every request of the turn.